A setup script for a translation agency's Java backend provisions a cloud workspace for its AI agent and exits silently. The operations person wants the script to print an identifier for what it made, and wants to recognize that identifier among other values in the logs.

The workspace is a Claude Managed Agents environment. In the Anthropic Java SDK, the beta call `client.beta().environments().create(...)` returns an environment object, and `environment.id()` gives its ID:

```java
var environment = client.beta().environments().create(EnvironmentCreateParams.builder()
    .name("my-dev-env")
    .config(BetaCloudConfigParams.builder()
        .networking(BetaLimitedNetworkParams.builder()
            .allowPackageManagers(true)
            .allowMcpServers(true)
            .build())
        .build())
    .build());
System.out.println("Environment ID: " + environment.id()); // env_...
```

Environment IDs begin with `env_`, which makes them easy to spot in log output. The name chosen in the builder, `my-dev-env` here, is a separate value from the ID that the call returns.